**I'm new to the TypeScript Agent SDK. If my app just sends `/context` as the prompt, is there structured data I can read, or do I have to call a method?**

There is structured data in that case too. When your application sends `/context` as a prompt rather than calling `getContextUsage()`, Claude Code attaches an `SDKContextUsage` payload to the assistant message that delivers the result. Look for it in that message's `context_usage` field, which requires Agent SDK v0.3.232 or later.

The two routes use differently named types. The `/context` prompt gives you `SDKContextUsage` on an assistant message, while the `getContextUsage()` method returns an `SDKControlGetContextUsageResponse`.